An IT administrator named Devi is preparing laptops for a small engineering team. The fleet is mixed: older Intel MacBooks, newer Apple Silicon ones, x64 Windows desktops, two ARM64 laptops on Windows 11, and one ARM64 machine still on Windows 10. She wants to know how many different Claude Desktop installers to collect.

Three downloads cover everything. The macOS download of Claude Desktop is a universal build, so one file serves both Intel and Apple Silicon Macs. The standard Windows download is for x64 processors and also for ARM64 on Windows 11, which takes care of the desktops and the two ARM64 laptops. The exception is the last machine: Windows 10 on an ARM64 processor needs the separate ARM64 installer. After installation, each engineer finds Claude Code in the app's **Code** tab.